**Reloading a plugin you added earlier in the session**

Suppose a TypeScript Agent SDK application added a plugin folder partway through a session and now wants it reloaded. A plain `reloadPlugins()` call is enough, because Claude Code keeps the folder in the session and includes it whenever the plugins are reloaded. Once a folder has been added, there is no need to list it again in the option that first introduced it, `addPlugins`, which is supported from Agent SDK v0.3.301 and Claude Code v2.1.301.